Grading many student answers against one lengthy rubric means resending the rubric with every Claude API call. To have that fixed part cached and reused, give it its own text block at the start of the user message, end the cached prefix there, and let the changing request follow unmarked.

```json
"messages": [{"role": "user", "content": [
  {"type": "text", "text": "<shared context>", "cache_control": {"type": "ephemeral"}},
  {"type": "text", "text": "<varying question>"}
]}]
```

Retrieved documents and few-shot examples are handled the same way. In prompt caching this layout is called shared prefix, varying suffix, and the marker is the `cache_control` breakpoint.